**Plugins API availability**

The Plugins API is available to Claude Enterprise organizations only, and that limit covers its Set Plugin Installation Setting endpoint (`POST /v1/organizations/plugins/{plugin_id}/installation_settings/{target}`), which writes an organization-owned Plugin's installation setting. Two kinds of organization are explicitly excluded. Claude Platform organizations, also called Claude Console organizations, cannot use the Plugins API. Organizations that have HIPAA readiness enabled cannot use it either.